**Is it dead code to handle `cmek_key_revoked` in my Compliance API client? I've never seen it come back.**

You haven't seen it because the local session messages endpoint doesn't currently return it. The value is reserved as a `provenance.reason` for content encrypted under your organization's customer-managed key when that key is unavailable. At present, an unusable key, such as a revoked one, makes the request fail with 503 Service Unavailable, and you get no `content_unavailable` messages for that condition.

Keep both paths. Handle the 503 at the HTTP level, since that is where a key problem surfaces now, and retain the `cmek_key_revoked` branch so that your client stays forward compatible.